**Q: After a reconnect, one message in my Claude Managed Agents client never gets its "processed" update. I add every ID from the history to my seen set. Related?**

Likely. An event with no `processed_at` is still queued, and the live stream sends it once it is processed. If you put its ID in the seen set during the history pass, your dedupe check discards that later delivery. Skip such events. In TypeScript, with the stream already opened:

```ts
const seenEventIds = new Set<string>()

for await (const event of client.beta.sessions.events.list(session.id)) {
  if (!event.processed_at) continue
  seenEventIds.add(event.id)
  handle(event)
}
```

`handle` is your own event handler. Only processed events are handled and marked as seen here; the queued ones reach `handle` through the live stream.